To let a sandboxed command on Linux or WSL2 create user namespaces, as Chromium's or Electron's own sandbox must, edit `~/.claude/settings.json` or your organization's managed settings and add the following for Claude Code v2.1.305 or later:

```json
{"sandbox": {"enabled": true, "allowNestedUserNamespaces": true}}
```

The key doing the work is `sandbox.allowNestedUserNamespaces`. Weigh the warning first: this value relaxes Bash sandboxing, and code that began in a sandboxed command may finish up executing outside the sandbox.